**Q: I work in .NET and would like to try building an MCP client. What do I need installed, and am I stuck on Windows?**

No, the C# tutorial for building an MCP client works on Windows, Linux, or macOS. MCP stands for Model Context Protocol, and the client you build is an LLM-powered chatbot that runs as a console application and connects to MCP servers.

Besides a supported operating system, you need two things. The first is .NET 10.0 or higher, so an older .NET installation has to be upgraded before you begin. The second is an Anthropic API key, which you get from the Claude Console and which the chatbot uses to call Claude. Working through the Build an MCP Server tutorial beforehand also helps, because it shows how clients and servers communicate.